To find out whether a new customer can be onboarded to Enterprise Frontier Safeguards (EFS), a platform on Claude Models on Google Cloud (Google managed) compares that customer with a list downloaded from Anthropic. EFS is in beta, which Google Cloud calls Preview. A customer who doesn't match is a question for the Anthropic account team. The downloaded list has an ID that the platform holds on to, such as `elst_011CZkZEw1jJdr7oATSiWoB2`. The `elst_` prefix marks the ID of Anthropic's eligibility list.